The `fhir-developer` skill in Anthropic's Claude for Healthcare plugin (GitHub repository anthropics/healthcare) covers FHIR API development and includes a reference file on pagination, `references/pagination.md`. Its opening rule reads: "All search results MUST support pagination. Return a Bundle with navigation links." A Bundle here is the FHIR resource that wraps a page of search results, and the navigation links are URLs inside it that point to the current page and to other pages of the same search. The plugin is experimental and not validated for clinical use.